An `AnthropicInvalidDataException` shows up in the logs of a math-olympiad practice site right after its Java developer starts loading request settings from a table and passing each one to the builder as raw JSON. Switching the call to streaming changes nothing.

The cause is the `thinking` setting. The Anthropic Java SDK lets a documented JSON body parameter receive a `JsonValue`, its raw JSON type, in place of the typed value, as in this builder line:

```java
.stopSequences(JsonValue.from("STOP"))
```

A non-null `thinking` value on a Messages request is an exception. The SDK reads that parameter itself before the request goes out, so `create()` and `createStreaming()` both throw `AnthropicInvalidDataException`. That is why streaming made no difference. The fix is to keep a non-null `thinking` out of the raw JSON path. The same restriction covers `model` and `maxTokens`, which the SDK also reads before sending.